A developer maintains a travel-journal product with its own website and a connector. People who find the connector need an account with the product, and he would like them to get one without filling in a password form. He wants the same option on the website.

Signing in with Claude fits. It is a feature of Claude Platform OAuth, currently in beta, that lets users sign up for and log in to a product with their Claude account. He starts by setting up his OAuth app, the product's registration with Anthropic, for sign-in. He can then let people sign up from his connector or sign in from his product. To open the app to any Claude user, he publishes it for review.